A team lead, Siobhan, noticed that a deploy script running in Claude Code's sandbox couldn't see a credentials folder that the sandbox hides by default. She committed a rule to the repository's `.claude/settings.json` to make the folder readable for everyone, and nothing changed. Moving it to `.claude/settings.local.json` made no difference either.

The key she used, `sandbox.filesystem.allowRead`, re-opens reading for specific paths, and Claude Code accepts it in any settings file: user, project, local or managed. Project and local settings come with limits, though. In those two files, Claude Code ignores an `allowRead` entry for a credential location that is hidden by default, and it also ignores an entry for any path inside such a location. Both of Siobhan's attempts hit that limit. If the aim is to keep a credential file protected yet usable through the sandbox proxy, the setting for that is `sandbox.credentials`.